**The switch is on, but Claude still writes no tool scripts**

An IT lead at an architecture practice deployed `codeModeWithSandboxEnabled` set to `true` through an MDM profile. A developer on Claude Desktop 19.39161.0 turned the feature on in their Claude Code `settings.json`, yet nothing changed.

In Claude Desktop on third-party (3P), that key lets users turn on Code Mode, the experimental feature in which Claude writes scripts that call its tools, in sessions that use the sandbox. It doesn't lift the other conditions. Code Mode still stays off under `allowedWorkspaceFolders`, the list of folders that Claude works in, and under limits on built-in tools.

The lead should check whether the profile sets `allowedWorkspaceFolders`, whether `disabledBuiltinTools` removes a tool from Code sessions, or whether `builtinToolPolicy` sets a tool or a rule to `"ask"`. Before loosening any of them, remember that Code Mode scripts run outside the sandbox.